**Q: New to Claude Code here. How does Claude look at my files, and is it limited to source code and plain text?**

Claude opens files with a built-in tool called Read. It takes a file path and returns the file's contents with line numbers.

Read isn't limited to text. It also handles three other kinds of files: images, PDFs, and Jupyter notebooks. You can point Claude Code at a screenshot, a `.pdf` specification, or an `.ipynb` notebook, and the same tool handles it. Each kind has size limits of its own, and Read refuses files whose extension it treats as binary, such as `.zip` or `.xlsx`.